# Glossary: authentication terms for Anthropic SDKs on API version 2026-10-21

**Credential.** The one thing an Anthropic SDK client authenticates with. Under Claude API version `2026-10-21` the API key and the authentication token share the `Authorization` header, which leaves a client room for only one of them.

**Credential option.** A setting that supplies the credential from code. A client holds only one from its language's list:

- Python `anthropic` v2: `api_key`, `auth_token`, `credentials`, `config`, `profile`
- TypeScript `@anthropic-ai/sdk` v1: `apiKey`, `authToken`, `credentials`, `config`, `profile`
- C# `Anthropic` v13: `ApiKey`, `AuthToken`, `ClientOptions.Credentials`

**Credential precedence.** The ranking that a client applies when code passes no credential. Python v2 and TypeScript v1 check five places and stop at the first match:

1. `ANTHROPIC_API_KEY`
2. `ANTHROPIC_AUTH_TOKEN`
3. the profile that `ANTHROPIC_PROFILE` names
4. the workload identity federation variables
5. the active profile on disk

Once a credential is passed in code, these clients consult neither the environment nor the disk for another.

**Named profile.** The profile selected through `ANTHROPIC_PROFILE`. It holds third place, ahead of federation.

**Active profile.** The on-disk profile named in the `active_config` file, or `default` otherwise. It comes last.

**Workload identity federation variables.** The variables in fourth place, above the active profile. The ranking of these two changed. TypeScript v0 preferred the active profile. Python v1 preferred it when `ANTHROPIC_CONFIG_DIR` was set or an `active_config` file existed. A Python application that needs to keep using that profile should set `ANTHROPIC_PROFILE`.